**What stays out of a demand letter**

One poorly worded sentence in a demand letter can waive privilege on related analysis, warns a litigation skill from Anthropic. To guard against that, counsel are asked before drafting to name the internal material that has to be kept out. The examples given are unverified facts, the sender's own doubts about its case, its strategic reasoning and earlier settlement discussions. This step is the privilege-filters question, part of the strategic block in the `/demand-intake` skill of the claude-for-legal repository.